**Q: My CFO wants ROI on our Claude Cowork rollout. Can't I just report hours saved and call it done?**

Hours saved is the easiest number to reach for, but it leaves out the largest part of the impact. Claude Cowork is Anthropic's product for delegating multi-step knowledge work to Claude, and its biggest source of impact is work that wasn't happening before. A time-saved figure cannot see that new work.

Anthropic frames rollout success as three questions: are people using it, how deeply, and is it paying off. The third one, value, is the hardest to fill in for exactly this reason. Self-reported hours re-allocated per week is still a listed value metric, but it sits alongside named wins per cohort, workflows now running on Claude, and a cost-to-value comparison.